**Optional headers on Get File Metadata**

The Claude API's beta Get File Metadata endpoint, `GET /v1/files/{file_id}`, accepts three headers, and each one is marked optional:

- `anthropic-version`, a string
- `anthropic-beta`, an array of `AnthropicBeta` values
- `anthropic-workspace-id`, a string

Two of the three carry a single string, while `anthropic-beta` is the one typed as an array. A curl request to the endpoint can set the version like this:

```bash
-H 'anthropic-version: 2026-10-21'
```